Early in scoping an eval, check whether the Claude feature draws on data outside the app, for example a search index it queries, a database, or a customer's private documents. A dependency like that has to be noted right away, because later decisions hinge on how it can be handled. Making the eval reproducible in this situation takes fixtures or a test instance.